**Getting content into PHP traces**

Recording content alongside the spans for Claude API calls is a client-level choice in the Anthropic PHP SDK's OpenTelemetry support. The setting lies two arrays deep in the constructor call. Start with the `openTelemetry` named argument of `Anthropic\Client`, add a `traces` entry holding its own array, and in that inner array assign the string `'content'` to the key `contentMode`.

```php
use Anthropic\Client;

$client = new Client(
    openTelemetry: ['traces' => ['contentMode' => 'content']],
);
```